**Finding what overrides your disabled plugin**

You set a Claude Code plugin to `false` under `enabledPlugins` in `~/.claude/settings.json`, yet it keeps loading. Some source ranked above your user settings has it set to `true`. To see which, read the plugin's row in `/plugin` or `claude plugin list`. It identifies the winner as `managed`, `cli flag`, `project`, or `project, gitignored` (meaning `.claude/settings.local.json`), in text like `Disabled in ~/.claude/settings.json but still loads — project settings enable it, which overrides your user setting`.